**Adding a second workspace to a bucket that's already in use**

A bucket that already receives data from one workspace can't tell you, through new objects, whether attaching another workspace has taken effect. Ask your Anthropic account team before sending real traffic from the added workspace. API responses don't settle the question either: with Enterprise Frontier Safeguards customer-owned storage (beta), reading the workspace back or finding the `active` status shows nothing about it. For an Amazon S3 bucket that no other workspace writes to, the confirmation is the arrival of new objects under `slab/` or `safeguards-data/slab/`.